While writing her first automation script for Claude Code, a QA engineer has three wishes. She wants to tell Claude something, keep the script's chatter out of the conversation record, and occasionally bring everything to a halt.

All three are covered by the standard JSON output that every Claude Code hook can return, as described in the hook-development skill of Anthropic's plugin-dev toolkit. A hook is a script triggered by a Claude Code event, and its standard output has three fields:

```json
{
  "continue": true,
  "suppressOutput": false,
  "systemMessage": "Message for Claude"
}
```

Setting `continue` to false halts processing; its default is true. `suppressOutput` hides the output from the transcript, and its default is false. `systemMessage` holds a message that is shown to Claude. To silence her script, the engineer sets `suppressOutput` to true, and she sets `continue` to false only when she wants processing to stop.